**Q: cma-sandboxes won't install and I haven't touched the egress settings. I thought leaving a value empty just meant "use a default"?**

For this setting, empty blocks the install. The cma-sandboxes Helm chart from anthropics/anthropic-cli refuses to install while `egress.clusterCIDRs` is empty, unless `egress.clusterIsPrivate` is true. The check exists so that the API endpoint is never left reachable by omission, meaning simply because someone forgot to fill in a value.

You have two ways past it. One is to fill in `egress.clusterCIDRs` for your cluster. The other is to declare the cluster private:

```yaml
egress:
  clusterIsPrivate: true
```

Use the second only if it describes your cluster, since it is what lets the install proceed with `egress.clusterCIDRs` still empty.